**Choosing an HTTP client setup for Linked billing refreshes in Python**

A developer who habitually wraps outbound calls in retry logic should make an exception for refreshing a customer's OAuth token under Claude Platform Linked billing (beta OAuth): a retry that arrives late ends that customer's link. What the call does need is short time limits, namely 2 seconds for connecting and 10 seconds for the reply. Anthropic's Python sample sets both limits with `httpx2`, the library that ships with the Anthropic SDK, and posts the JSON refresh body `request` to the token URL:

```python
httpx2.post(
    "https://auth.claude.com/v1/oauth/token",
    json=request,
    timeout=httpx2.Timeout(10, connect=2),
)
```